Among the APIs of the classic Zoom OAuth scope `phone:read:admin` are those for emergency and location data. The partner-built Zoom plugin's Classic OAuth Scopes reference, in Anthropic's knowledge-work-plugins repository, says this permission covers emergency addresses, emergency service locations, List default emergency address users, List nomadic emergency services users, List tracked locations, List real time location for users, List real time location for IP phones, List detectable personal location users and List users permission for location sharing.